During a cup final, a sports-analytics company's live commentary service on Claude Fable 5.1 started being throttled, although its own traffic was normal. A statistics backfill on Claude Fable 5 was running in the same organization.

The two jobs were competing because Claude Fable 5.1 and Claude Fable 5 share one rate-limit pool. Claude Fable 5.2 has its own separate limit, so moving the commentary to `claude-fable-5-2`, after reviewing its four breaking changes, takes it out of the backfill's pool.

Splitting by version would not work for a verified organization on Mythos models: Claude Mythos 5.2, Claude Mythos 5.1 and Claude Mythos 5 share a single combined limit. The capacity plan also cannot count on Priority Tier, which neither Claude Fable 5.2 nor Claude Fable 5.1 offers.